Lower latency, simpler coordinate-based workflows and controlled token spending all come from shrinking images before they reach the Claude API. Keep full detail when the task is computer use, screenshot understanding or reading dense documents. Otherwise downsampling pays off on Claude 4.7 and later models, where one picture may consume up to about triple the visual tokens (28×28-pixel patches) it would on standard-tier models, because they belong to the high-resolution tier.